# How long things last: transcripts, deleted memories and altered files

Three kinds of data in a Claude Managed Agents (beta) self-hosted deployment have lifetimes that are easy to misjudge. In what follows, the worker is your process that copies memory stores into the sandbox as files and syncs them.

**A session transcript lasts until you delete it.** Sessions are stateful resources, so finishing the work doesn't remove the transcript. Managed Agents is not eligible for zero data retention (ZDR), except for self-hosted Managed Agents under Legacy ZDR. It is not HIPAA eligible either, and that holds for every sub-feature, memory stores in self-hosted sandboxes included. This status applies to `/v1/agents`, `/v1/sessions` and `/v1/environments`.

**A memory deleted from the store may not stay deleted.** Take a store attached with `access: "read_write"`. If you delete a memory while a session's copy of that file has changed since the previous sync, the worker's next sync creates the memory again from the file. The deletion is reversed.

**A tampered file in a read-only store outlives ordinary syncs.** With `access: "read_only"`, a file can still be altered locally through `bash`, or through a custom tool or MCP server served from the sandbox. The alteration is never uploaded, and it isn't reverted automatically. It ends in one of two ways:

| Event | Effect on the altered file |
| --- | --- |
| The memory gets a new version in the store | The next sync overwrites the file with that version. |
| The worker finishes with the session | The directory is removed, and the file with it. |